# Decision guide: getting skill-creator test results in front of the user

After test prompts have run, the skill-creator skill from the anthropics/claude-plugins-official repository wants a human to see the outputs. Which route Claude takes depends on the environment.

**Is the session in Claude Code or Cowork?** If so, Claude always produces the eval viewer, an HTML review page made by `generate_review.py`, and does not hand-write a substitute. The order is fixed, and the skill puts it this way: "GENERATE THE EVAL VIEWER *BEFORE* evaluating inputs yourself." The aim is for the human to see examples as soon as possible, ahead of any revision by Claude. The emphasis exists because, by the skill's own observation, the Cowork setup seems to make Claude less inclined to generate the viewer.

**Is it Cowork specifically?** There is then no browser or display to open. Claude adds `--static <output_path>` so that the script writes a standalone HTML file without starting a server, and it offers a link that the user can open in their own browser. Feedback returns as a download: pressing "Submit All Reviews" saves `feedback.json`, which Claude reads. Access to the file may have to be requested first.

**Is it Claude.ai, with no way to open a browser?** The skill's Claude.ai instructions give two examples, a VM with no display and a remote server. In such cases Claude drops the browser reviewer and puts every test prompt and its output into the conversation. Files such as .docx or .xlsx outputs are saved, and the user is told where to download them. Claude then asks inline: "How does this look? Anything you'd change?"